A developer adding colored badges to a recruiting assistant's history view notices that some tool events seem to state the verdict twice, once nested and once at the top. She wonders which copy to trust.

In Claude Managed Agents (beta, header `managed-agents-2026-04-01`), either copy works. The `evaluation` object on a tool-use event names the permission policy that decided the call, and it has three shapes:

- `{"type": "always_allow"}`, with top-level `evaluated_permission` of `"allow"`.
- `{"type": "always_ask"}`, with top-level `"ask"`.
- `{"type": "auto", "evaluated_permission": {"type": ...}}`, where the nested `type` repeats the top-level value.

Under `auto`, a `reason_code` joins the nested object when the outcome is `ask` or `deny`, as in `{"type": "deny", "reason_code": "high_risk"}`. Since only `auto` has the nested copy, the top-level field suits a badge that covers all three policies. Her client should tolerate an `evaluation` type or `reason_code` that it doesn't recognize.